**Five sections, from counts to checklist**

Five sections make up the report that records issues found in a presentation under Anthropic's Pitch Agent plugin. A Summary comes first. Issue lists follow in falling order of severity: Critical Issues, then Important Issues, then Minor Issues. A Final Checklist closes the document. Above them all sits this heading, with the presentation's name filled in:

```markdown
# Deck Check Report: [Presentation Name]
```

This layout is the Deck Check Report template of the ib-check-deck skill in the anthropics/financial-services GitHub repository.